A QA tester on a team building a Zoom Marketplace note-taking app is writing expected results. One case puzzles her: what status should the app send back when a notification arrives for a company that has no record of installing it?

In the multi-tenant webhook example from the Zoom plugin's Marketplace Publishing & ISV Guide, the answer is HTTP 200. After the signature check passes, the handler looks up the installation by account ID, logs an unknown account, and still returns 200:

```javascript
  const installation = await getInstallation(accountId);
  if (!installation) {
    console.log(`Webhook for unknown account: ${accountId}`);
    return res.status(200).send(); // Still return 200
  }
  await processEventForCustomer(accountId, event, payload);
  res.status(200).send();
```

Installed accounts have their event dispatched by name and then also get 200:

```javascript
async function processEventForCustomer(accountId, event, payload) {
  switch (event) {
    case 'meeting.started':
      await handleMeetingStarted(accountId, payload);
      break;
    case 'recording.completed':
      await handleRecordingCompleted(accountId, payload);
      break;
  }
}
```

Her tests should therefore expect 200 in both cases, with handlers invoked only for installed accounts.